A runbook author at a wine-club subscription service is writing the entry titled "What we will see if a model we depend on is retired." The company's tasting-note agent runs weekly as a scheduled deployment, the Claude Managed Agents beta feature that starts sessions from a cron schedule.

The entry needs two branches. Ordinarily, if the deployment's agent version, its advisor, or an agent that it lists uses a retired model, the next scheduled trigger fails, logs a run with `error.type: "unknown_error"`, and pauses the deployment. The advisor and listed agents therefore need checking along with the main model. On Claude Platform on AWS the symptoms differ: the deployment remains active, and every scheduled trigger logs `session_creation_rejected_error`. That continues until the agent is updated and the deployment is moved to the agent's latest version.